The plugin-dev toolkit's comparison matrix rates the four MCP (Model Context Protocol) server types in Claude Code plugins on latency and setup. stdio, the local process type, has the lowest latency and easy setup. SSE (Server-Sent Events) has medium latency and medium setup. HTTP has medium latency and easy setup. WebSocket has low latency and medium setup.